Lucía types a follow-up into a cloud session of Claude Code on the web while Claude is still working, so the message waits in the queue. Then she spots that it names the wrong file. She wants it back before Claude reads it.

The 2.1.269 release added this to Claude Code on the web. A queued message in a cloud session can be taken back before Claude reads it: Lucía removes it from the queue, or presses Esc or Up, and the text returns to the message box, where she can correct it.

Her friend on the Free plan sees another change from the same release. For Free-plan users, claude.ai/code now opens the plans page with a path to upgrade, instead of a "Disabled by org admin" page with no way forward.